**The `image` content block with a `base64` source (Claude API)**

An `image` content block carries a picture to Claude inside a user message. Its `source` object has three keys: `type` set to `"base64"`, `media_type` naming the file format, and `data` holding the encoded string. The Claude Cookbook's Python vision-with-tools recipe uses `"image/png"` for its PNG nutrition label. In the snippet, `base64_string` stands for the file's base64-encoded contents.

```python
{
    "type": "image",
    "source": {
        "type": "base64",
        "media_type": "image/png",
        "data": base64_string,
    },
}
```